"How many configurations will we have to test?" asks the owner of a podcast show-notes service who wants a smaller Claude API bill. With an eval available, the method is a walk over a grid whose cells pair a model tier with an effort level: step down a tier on a pass, and raise effort on a fail.

Replayed on one measured migration with an ordinary workload, that walk reached the eventual cost winner in two cells. The entry cell, the highest cost-plausible new-generation tier at low effort, cleared the quality floor. The tier below then passed at low effort once the prompt was clean; with leftover prompt cruft it had failed. The walk's next move would be to probe one tier further down, which the actual program never tested. The owner should treat two cells as the shape seen in that replay and re-measure on the service's own eval.